# How to prepare for verifying Access Transparency events

The goal is to confirm cryptographically that no Access Transparency event on Claude Platform was removed or altered after it was committed to your organization's transparency log. The Compliance API supplies the evidence: signed checkpoints, which are statements committing to the log's contents, and Merkle proofs. The log is in beta.

1. **Reuse your Activity Feed access.** The same key and scope that read the Activity Feed also read the log: a Compliance Access Key with the `read:compliance_activities` scope.

2. **Choose tooling.** The log is served in the C2SP tlog-tiles format (https://c2sp.org/tlog-tiles). This open specification pairs signed checkpoints with static tiles of hashes and entries that can be cached. Software built for the standard can parse the checkpoints, tiles, and proofs, and a client that fetches the hashes can calculate any proof itself.

3. **Fetch the verification keys.** The verifier keys endpoint returns the public keys that sign checkpoints. Expect the list to grow. When a rotation is planned, the new key is listed ahead of its first signature and the earlier keys are not removed, which is why a checkpoint you obtained before the rotation still verifies after it.

4. **Arrange durable storage.** Keep the last checkpoint you verified so that later runs can be compared with it.

5. **Schedule the job.** Run verification at least daily; hourly is reasonable.

6. **Record what the results mean.** The log is informational. Anthropic has not designed or certified it to meet any security, privacy, or regulatory requirement, so you must judge for yourself whether it fits your obligations.